**Tracing a request through the Claude apps gateway**

Two tracing needs were addressed in Claude Code 2.1.295 (October 8, 2026). For a support case, an operator needs the ID that the upstream provider, such as Amazon Bedrock or the Anthropic API, gave a request; the gateway's `inference` audit event gained `upstream_request_id` for that. To line up Claude Code telemetry's `request_id` with the audit log of the Claude apps gateway, the gateway began returning a header on successful inference responses, named `request-id`.